**Charting three RAG pipelines together**

Seeing how basic RAG, summary indexing, and summary indexing with re-ranking compare takes a single Python call in the Claude Cookbook's Retrieval Augmented Generation (RAG) guide from July 2024. The chart uses sky blue, light green and salmon, and the results path is `evaluation/json_results`. The function that draws it is the guide's own helper, `plot_performance`:

```python
plot_performance("evaluation/json_results", ["Basic RAG", "Summary Indexing", "Summary Indexing + Re-Ranking"], colors=["skyblue", "lightgreen", "salmon"])
```